**Q: We have sessions on Claude Opus 4.8, Claude Opus 5 and Claude Fable 5.1. Can each of them take an `effort` change in a system message on Claude Models on Google Cloud (Anthropic managed)?**

Two of the three are listed. Per-message `effort`, set through a system message's `output_config`, is in beta on this platform for ten models: Claude Opus 5, Claude Opus 5.5, Claude Opus 5.6, Claude Fable 5.1, Claude Fable 5.2, Claude Mythos 5.1, Claude Mythos 5.2, Claude Sonnet 5.5, Claude Sonnet 5.6 and Claude Haiku 5.5. Your Claude Opus 5 and Claude Fable 5.1 sessions qualify, while Claude Opus 4.8 isn't among the ten.

The beta name is `mid-conversation-output-config-2026-07-01`. On Claude Sonnet 5.5 and Claude Haiku 5.5 the feature works only with thinking on.